**I'm new to Zoom's API and my request came back saying `does not contain scopes`. What does it want from me?**

Scopes are the permissions attached to an access token, and the message means that your token lacks the ones the request needs. According to the REST API troubleshooting guide (`common-issues.md`) in the Zoom plugin, part of Anthropic's knowledge-work-plugins GitHub repository, the fix is to add the scopes in Marketplace and re-authorize users.

The guide marks the re-authorization step as applying to User OAuth. If your app uses User OAuth, do both things: add the missing scopes in Marketplace, then have your users authorize the app again. The guide also lists a related file, `token-scope-playbook.md`, among its further references.